**`principal` on an API key: same thing as the creator?**

I've been reading `principal` as "whoever made the key." Correct?

Not quite. On the Claude API's `BetaAPIKey` object (returned by the beta Disable API Key endpoint), `principal` is the identity that the key acts as, which is either a User or a Service Account. The creator is reported separately, in `created_by`. When the key acts as a User, `principal` has the `type` `"user_actor"` and a `user_id` holding that User's ID:

```json
"principal": {
  "type": "user_actor",
  "user_id": "user_01WxYzAbCdEfGhJkMnPqRsTu"
}
```

A `principal` of `null` means that the key is not bound to any principal.